A 20% lower base price, at $4 input and $20 output per million tokens instead of $5 and $25, awaits applications that leave Claude Opus 4.6 for the current Opus model. The reliable knowledge cutoff advances from May 2025 to October 2026. One change needs attention: the effort parameter defaults to `medium` on the Claude API, not `high`. Context stays at 1M tokens and max output at 128K. The destination is Claude Opus 5.6.